**Flashcards for Server-Side Context Editing in the Claude API**

Context editing, a beta feature, clears selected content from conversation history before the prompt reaches Claude. Cover each answer and recall it from the prompt.

**Card 1.** *Which request field and endpoint apply context editing?*
The field is `context_management`, and the endpoint is `/v1/messages`.

**Card 2.** *What else must that request include, and why?*
It must include the beta header `context-management-2025-06-27`, since the feature has beta status.

**Card 3.** *What is a beta header for?*
On Claude Platform, a beta header gives access to experimental features and new model capabilities before they become part of the standard API.

**Card 4.** *Name the two server-side context edits.*
They are tool use clearing (`clear_tool_uses_20250919`) and thinking clearing (`clear_thinking_20251015`).

**Card 5.** *When are those edits applied?*
Both are applied in real time. That detail accompanies the feature's zero data retention status.

**Card 6.** *Is context editing eligible for zero data retention?*
Yes, `/v1/messages` with `context_management` is eligible, but restrictions apply to Covered Models.

**Card 7.** *Is it eligible for HIPAA?*
No, context editing is not eligible for HIPAA.

**Card 8.** *Which cost-saving feature does context editing interact with?*
It interacts with prompt caching, which caches prompt prefixes to bring down cost and latency.

**Card 9.** *Which dated identifier is the header: `context-management-2025-06-27` or `clear_tool_uses_20250919`?*
The first is the beta header. The second names the tool result clearing strategy.